The npm package `@ag-ui/claude-managed-agents` adapts Claude Managed Agents, agents that Anthropic runs with server-side sessions, to AG-UI. It keeps one AG-UI thread per managed session. Four other responsibilities also live in the package: token streaming, tool activity, interrupts and turn time caps. Anthropic's CopilotKit finance assistant quickstart, in `anthropics/claude-quickstarts`, uses this package as its adapter.